**Q: Should I open a ticket with Anthropic to get directory sync turned on for our Claude for Government tenant?**

A ticket isn't needed. Directory sync uses SCIM, the standard protocol through which an identity provider pushes users and groups, and a tenant administrator sets it up entirely on the Identity and access page. Anthropic takes no action in that process.

One prerequisite applies: the tenant must have at least one verified domain before you can generate a SCIM token, the credential your identity provider uses to authenticate. Domains that Anthropic registered for you during onboarding count as verified already.